**My understanding is that the Epiq Access plugin for Claude has its own separate permission system, so we'd have a second set of rules to manage. Correct?**

That isn't how the plugin is described. Its Claude marketplace listing says that data security and governance are ensured "with the same Epiq Access permissions and controls." In other words, by the listing's account, the rules that govern access on the Epiq Access platform are also the rules that apply when someone asks for that data through Claude. The listing's one-line summary points in the same direction, calling the plugin "Secure, identity-aware access to the Epiq Access platform."